A vending-machine support line answers texts through the Claude API, and the only traffic figure anyone kept is 864 requests a day. There are no timestamps and no `usage` logs. How often would a request find its prompt prefix still in the cache?

With only aggregate volume, the fallback is a Poisson-arrival approximation: hit rate ~ `1 - e^(-lambda·TTL)`. TTL is the cache entry's time-to-live, and lambda is requests per second, here 864 / 86,400 = 0.01.

```python
import math

lam = 864 / 86400  # requests per second
hit_rate = 1 - math.exp(-lam * ttl_seconds)
```

The TTL goes in seconds to match lambda. This beats comparing the average gap with the TTL, which ignores burstiness. Had timestamps been logged, simulating a TTL walk over them would be the method to use.